For months, a cheese dairy's ageing-log agent stayed small by deleting its oldest screen captures. The team is now switching to a Claude model with preserved thinking and asks whether that cleanup routine can come along unchanged.

It shouldn't. How to shorten the history of a computer use tool loop depends on the model. Where the model has preserved thinking, the recommended method is on-demand compaction, which is in beta. Pruning, the removal of older screenshots, should be avoided there, because taking a screenshot out invalidates the thinking that came after it. On other models, pruning older screenshots is the recommended method, so the dairy's routine was right for its previous model. For the new one, the team replaces the deletion step with on-demand compaction, applied before the history reaches the Claude API's image count and request size limits.